The deployment settings pane in the new Microsoft Foundry portal opens when you choose **Deploy**, then **Custom settings**, on a Claude model card. It asks for three things. **Deployment name** starts out as the model ID, accepts a custom value, and is fixed once the deployment exists. **Model version** decides the hosting option, either Hosted on Azure or Hosted on Anthropic. **Region scope** is **Global**, or **Data Zone** when the deployment is hosted on Azure.